**We just moved our agent to Opus 4.6. Should I still set up `compaction_control` in the Python SDK?**

For Opus 4.6, the recommended option is server-side compaction. The Claude Cookbook's compaction recipe, published November 24, 2025, gives the reason: server-side compaction handles context management automatically, without any SDK-level configuration. The `compaction_control` parameter belongs to the other approach, SDK-based compaction, where the Anthropic Python SDK watches token usage and swaps the conversation history for a summary when a threshold is exceeded. That approach still has uses. The recipe names two: running an older model, and wanting a different, cheaper model to write the summaries. If neither applies to your Opus 4.6 agent, choose server-side compaction.